"Let's spin up our own channel and a permanent committee for this," suggests Marguerite, a platform architect who wants to work on token handling in the Model Context Protocol (MCP) with four engineers from other companies.

The MCP Authorization Interest Group is set up differently. Its discussion and rough consensus happen in one channel, `#auth-ig` on the MCP Contributors Discord, and in one recurring call, a 45-minute meeting held every 2 weeks. There are no per-topic channels; each topic gets its own Discord thread inside `#auth-ig`. The group's work products are drafts and demos rather than new standing groups. Marguerite and her colleagues therefore open a thread for their topic, write a draft or build a demo, and request a slot on the call to present it.